Late on a Friday, a construction firm's deputy general counsel finds that the paper served that afternoon belongs to a criminal investigation. She hopes to run it through the same review she uses for civil document requests.

The subpoena-triage skill in the litigation-legal plugin of Anthropic's claude-for-legal repository does not carry that review out. It treats a grand jury subpoena as criminal and outside its scope, and it tells Claude to flag it for immediate escalation to criminal counsel.

When `/subpoena-triage` classifies a document as grand-jury, Claude is instructed to stop and escalate according to the plugin's configuration file:

```
~/.claude/plugins/config/claude-for-legal/litigation-legal/CLAUDE.md
```

The objections framework, compliance plan and deadline calendar that the skill builds for other subpoena types come after that stopping point, so her next step is criminal counsel.